A product analyst working through Anthropic's prompt evaluations course on his own had reached the fifth lesson. His test run had finished, and he wanted to look over how it came out before moving to the next lesson.

Lesson 5, "Promptfoo for evals: an introduction", handles this with a separate command. The README in `prompt_evaluations/05_prompt_foo_code_graded_animals` of the anthropics/courses GitHub repository says that the results can be viewed afterwards by running `promptfoo view`. Running the evaluation and viewing its results are two steps, so with `ANTHROPIC_API_KEY` already set, the full sequence is:

```
promptfoo eval
promptfoo view
```

He had already done the first line. Typing `promptfoo view` was the remaining step to see the results of that run.